**Q: I learned MCP a while back, when I was using SSE for remote servers. For an MCP Registry listing, I set the type to SSE, right?**

Only if you need to support existing clients. The SSE transport is deprecated, and remote servers should use Streamable HTTP. In the `server.json` that you publish to the MCP Registry (currently in preview), the transport is set by the `type` property of each `remotes` entry. It takes either `"streamable-http"` or `"sse"`.

The recommended entry looks like this:

```json
"remotes": [
  {
    "type": "streamable-http",
    "url": "https://analytics.example.com/mcp"
  }
]
```

Reserve `"sse"` for the case where existing clients still depend on that transport.